When you add an MCP (Model Context Protocol) server with pre-configured credentials to Claude Code, you may want the OAuth redirect callback to use one fixed port. Claude Code offers two ways to pin it. One is the `--callback-port` flag given while adding the server. The other supplies the port through the environment, in the variable named `MCP_OAUTH_CALLBACK_PORT`.